**Q: So I'm thinking of following SEC announcements and the Federal Register together. What SEC feeds are there, and am I going to see the same rule twice?**

You probably will. The source catalog for the reg-feed-watcher skill in Anthropic's regulatory-legal plugin notes that SEC rules-adopted news typically also posts to the Federal Register, so those items should be deduplicated.

SEC press releases come as open RSS at `https://www.sec.gov/news/pressreleases.rss`, covering rules, enforcement and speeches in press-release form only. The SEC's RSS hub is sec.gov/about/rss-feeds. Separately, EDGAR structured-filing feeds at sec.gov/structureddata/rss-feeds update every 10 minutes during business hours. The catalog verified these URLs as of May 2026.